**Q: So every lesson from `k12-lesson-plan-creation` comes with a student worksheet, right?**

No. Under its output contract in Anthropic's repository anthropics/k12-teacher-skills, the skill produces student materials only when students hold a printed page. A K-2 phonics lesson or an oral lesson may have no student materials at all. At the other end, a source-heavy lesson may have student materials and also a separate source packet. The skill's subject file says what belongs on the student page, and that guidance is adapted to the lesson. Beyond those, any other page the lesson needs ships with the package. Cards, a sorting mat and a template are the examples the contract gives.